The retired Haiku models, Claude Haiku 3.5 and Claude Haiku 3, share the same status on three platforms: the Claude API, Amazon Bedrock, and Claude Models on Google Cloud (Google managed). Migrating Messages API code from either to Claude Haiku 5.5 takes two stages. Stage one is every change that applies to Claude Haiku 4.5 code, such as removing sampling parameters and replacing assistant prefill. Stage two covers the older models only: model IDs, code execution and text editor tool versions, stop reasons, trailing newlines, and prompts.